**Verifying new devices before they connect to Claude remotely**

In Claude's unified chat and Cowork experience on Enterprise plans, work moves between desktop, web, and mobile. Admins can add a check to remote connections: a device that is new must be verified by the member first, and only then can it reach Claude on the member's computer. The organization setting that imposes this step is Require Trusted Devices.